**Q: I edited our org policy two minutes ago to let Anthropic's EFS accounts in, reran the apply, and it's still blocked. What did I get wrong?**

Possibly nothing yet: a Google Cloud policy change can take up to 15 minutes to take effect. While you wait, check three things for Enterprise Frontier Safeguards (EFS, in beta) customer-owned storage.

First, each address needs the `serviceAccount:` prefix in the policy:

```
serviceAccount:anthropic-efs-verify@anthropic-storage-us.iam.gserviceaccount.com
```

Second, `constraints/iam.managed.allowedPolicyMembers` lists accounts one by one, so all of them must be there: Anthropic's seven and your project's Cloud Storage service agent.

Third, you must change every constraint that applies to the project. If `constraints/iam.allowedPolicyMemberDomains` also applies, it needs its own handling, because it lists whole organizations only.